Before sketching a diagram for his team, a network engineer named Olu needs to know where a coding agent's containers sit, whether they can reach the outside world, and who can touch their shared files. The deployment is the AWS CDK stack in Anthropic's riv2025-long-horizon-coding-agent-demo repository, built for the AWS re:Invent 2025 demo and now archived. Its infrastructure README describes four network choices. The stack uses the default VPC, which the README calls the "simplest setup". The mount targets for EFS, the persistent file storage, are in private subnets. The ECS tasks, which run the agent's container, can access the internet because they need the Anthropic API. Finally, a security group restricts EFS access to the ECS tasks only.